**Swapping in a working Claude API key**

A colleague handed over a half-configured machine for a furniture-assembly help bot, and the key saved in its settings file gets refused. The developer has a valid key and wants the server to pick it up.

On the Docker Compose stack of self-hosted Claude Managed Agents, which is for development, a rejected Claude API key appears as a `not_ready` answer from the readiness check, with the `upstream` check in the state `failed`. Correct `ANTHROPIC_API_KEY` in `.env`, then bring the stack up again in the terminal kept for `docker compose`.

One thing can defeat the edit: when the shell also sets `ANTHROPIC_API_KEY`, Compose uses the shell's value over the one in `.env`. In that case, clear the variable first:

```bash
unset ANTHROPIC_API_KEY
docker compose up -d
```